A Claude Cowork plugin is, in the words of Anthropic's Claude Cowork product guide, "a pre-built toolkit for a role or workflow." Installing one replaces two recurring chores: wiring up connectors (MCP integrations with apps) one at a time, and re-explaining how the team works in every session. Once the plugin is installed, Claude knows the vocabulary, the steps, and the outputs that the workflow expects.